**HIPAA-ineligible features and the `400` error**

Features rated "No" for HIPAA in the Claude API eligibility tables must never receive protected health information (PHI) from an organization with HIPAA readiness enabled. The API may refuse an ineligible feature with a `400` error like this one:

```json
{
  "type": "error",
  "error": {
    "type": "invalid_request_error",
    "message": "The requested features are not available for HIPAA-configured organizations: code_execution."
  }
}
```

The rule doesn't depend on that response. Whether the request is rejected or accepted, PHI stays out of any feature marked "No".